Step 4 of Anthropic's single-agent-loop-kit skill gives a two-stage response when calling a subagent as a tool scores worse than the last kept variant. First the traces are read, then a fix is recommended. If the person agrees, the fix is made and the eval is rerun as the next variant. When the result is still worse after that fix, the skill recommends reverting to the handoff and noting in `PLAN.md`, the kit's plan file, what the tool version lost on.